**"Remove this group's access to all [number] projects"**

"Remove this group's access to all [number] projects" revokes projects already shared with a Claude Enterprise group. An admin opens the group's edit form, selects this option under Visibility settings, and saves the group. It affects existing shares only and doesn't block future sharing. The reverse holds for turning off "Share resources with this group," which blocks new shares but leaves existing ones, so getting both effects takes both actions. The removal runs in the background and can take several minutes or longer for groups with more than 1000 shared projects.